Anthropic has confirmed that a construction-software firm is eligible for Enterprise Frontier Safeguards (EFS), which is in beta, and an Organization Admin has accepted the terms. The developer of its site-report summarizer on Claude Platform wonders whether the workspace can go on without any cloud storage of its own.

It can't, if it is to be on EFS. EFS depends on customer-owned storage, which means keeping Sealed Safety Data (prompts, responses and model reasoning, encrypted in Anthropic's format) in a bucket in your own cloud account. That bucket is called the Safety data bucket, and EFS requires one. On Claude Platform it can be in Amazon S3 or Google Cloud Storage. The developer opens the workspace's Data retention page in the Claude Console and selects the bucket under **Sealed Safety Data storage**. A workspace that later stops using customer-owned storage leaves EFS.